A gym chain's C# backend writes weekly training plans overnight. The code was copied from a chat feature on Claude Opus 5, so it still asks for accelerated responses that a nightly job doesn't need. The developer is moving it to Claude Opus 5.6 and wants ordinary speed.

The copied setting is fast mode, requested in the Messages API with `speed: "fast"`. Moving to standard speed takes up to two removals. First, the `speed` parameter comes out of the request; the C# and Go SDKs spell it `Speed`. Second, the `fast-mode-2026-02-01` beta header comes out as well, if the code sends it.

The cleanup matters on any platform. Where Claude Opus 5.6 doesn't have fast mode, a request with `speed: "fast"` returns an error. Where Claude Opus 5.6 has it, such requests are billed at premium prices.